**How to Book a Single Activity with the Civitatis Plugin for Claude**

These steps take a traveler from a destination to a checkout link using Civitatis, a tours and activities plugin from the Claude marketplace.

1. **Ask about a city.** Name the place you plan to visit. The Civitatis plugin answers with an interactive carousel of top-rated activities, each presented with its price, duration and category.

2. **Filter the results.** If you already know what kind of outing you want, narrow the carousel by type. Walking tours, museums, food experiences and free tours are among the types you can filter by.

3. **Open an activity.** Tapping into any activity brings up its full details. You will see real photos, a description, the cancellation policy and ratings from travelers, so you can read the cancellation terms before going further.

4. **Check live availability.** The plugin looks up availability by date and by time slot. Options for adults and for children are included in the check.

5. **Add a session to your cart.** Once you have picked a date and time slot, put that session in the cart. The plugin then gives you a secure checkout link.

6. **Finish on civitatis.com.** Adding a session to the cart does not complete the booking. Follow the checkout link, and complete the booking on the civitatis.com website.